**Q: We're moving off Claude for Government Web. Can staff just keep chatting with Claude in a browser tab if they'd rather not install anything?**

No, they need the desktop app. After an agency moves from Claude for Government Web, people work with Claude in the Claude Desktop app, which includes Chat, Cowork, and Code. Your agency's IT team deploys that app.

The browser keeps three jobs only: signing in, viewing one's own account, and administration. A staff member who wants to draft a memo with Claude does that in Claude Desktop, while an administrator who needs to change a setting opens the admin portal in a browser. The old web app is retired and can't serve as a fallback.